**Asset classes and asset keys in TRES Finance**

An asset class in TRES Finance, USDC for example, can span many asset keys and chains. A rollup rule, which consolidates repetitive sub-transactions into one entry per interval, does not work at the class level: each rule targets exactly one asset key. The tres-rollup-rules skill in the TRES Finance plugin for Claude Code reminds Claude of this difference when a user scopes the analysis by asset class.